**Expected audience and the federation rule's audience**

**Expected audience** is a value on an OAuth app's **Client authentication** tab. In Linked billing (beta, Claude Platform OAuth), the client assertion, a JWT from your identity provider sent to `auth.claude.com`, must have exactly one audience, and it must be this value. The back end also sends a JWT to federation for the Claude API. That one must have the federation rule's audience, which is `https://api.anthropic.com` when the rule leaves its audience blank.